# Questions and Answers on k12-lesson-differentiation

**What happens first when the skill runs?**
Anthropic's `k12-lesson-differentiation` skill, part of Claude for Teachers, opens with Step 0, a routing step performed silently. It settles four matters: the subject, the curriculum, whether the Learning Commons Knowledge Graph connector is available, and the teacher's state.

**Which standards apply if a teacher never indicates a state?**
Math and ELA fall back to CCSS, and science falls back to NGSS. A single footer line in the teacher plan then offers to re-anchor the work for Texas, Virginia, Oklahoma or another state with a distinct framework. Social studies is the exception, since Claude is told to ask for the state before going further.

**Can it write a brand-new leveled lesson or a quiz?**
No. It works only from a lesson the teacher brings or names. New lessons with differentiated or leveled materials are the job of `k12-lesson-plan-creation`, delivered as one package. Grading, rubrics, assessment feedback and quizzes are excluded.

**Why is technical vocabulary kept out of the chat?**
Every line is visible to the teacher, text beside tool calls included. The skill therefore directs Claude to keep quiet between calls or to speak about the differentiation plan and the three tier documents, avoiding tool names, file names, "JSON", "artboards" and "rendering". It allows "Word document" only on the Word path, with "your documents" or "pages" otherwise. A failure is reported as the documents not being made.

**Who holds the rights?**
The skill is copyright 2026 Anthropic, PBC and copyright 2026 Learning Commons, and its license is Apache-2.0.